Liability cap structure is of no interest to procurement, whose concerns are price, renewal mechanics and approval routing. Indemnity scope likewise doesn't matter to a department head who owns the budget; that reader wants to know the cost, whether the team can use the product, and what happens if it breaks. Both profiles are claims made in the audience table of stakeholder-summary, the skill that writes business-facing contract summaries in the commercial-legal plugin of Anthropic's claude-for-legal GitHub repository.